A chess-coaching site has a Python process that sleeps in a loop, wakes on Sundays and starts an agent. The developer would rather register the job once and delete the loop.

In the Python SDK, `client.beta.deployments.create(...)` creates a Claude Managed Agents scheduled deployment, which opens a new session at every cron firing. It takes keyword arguments, and the SDK adds the required `managed-agents-2026-04-01` beta header by itself.

```python
deployment = client.beta.deployments.create(
    name="Sunday game review",
    agent=agent.id,
    environment_id=environment.id,
    async_tools={"type": "enabled"},
    initial_events=[
        {
            "type": "user.message",
            "content": [{"type": "text", "text": "Go over this week's student games."}],
        },
    ],
    schedule={
        "type": "cron",
        "expression": "0 9 * * 0",
        "timezone": "America/New_York",
    },
)
```

`agent` and `environment_id` are required and receive the IDs of existing objects. A text starting event is a `user.message` whose `content` is a list holding a `text` block. Async tools, enabled here for each run's session, change how a client answers calls.